# Decision guide: fitting Claude Commerce Agents to your business

The backend interface in Anthropic's `commerce-agents` repository covers more than a single-seller store. Find the situation that matches yours.

**You run a marketplace.** Treat seller as a search dimension. The merchant agent acts for whichever operator the session names. At checkout there is one hosted checkout URL per seller.

**You sell on account or contract pricing.** The shopping agent quotes the price that belongs to the session's account.

**You have a checkout.** The checkout card links either to your own checkout route or to the platform's hosted checkout URL. Your backend returns the URL and your host renders it, so the model never sees it.

**You have no checkout of your own.** Either turn the cart off, or hand it to a quote, a purchase order or a hosted checkout URL.

**You are running a pilot and have not connected a system yet.** Stub it. A stubbed method answers with an unavailable result and changes no prompt bytes. A shopping pilot needs search and product details, with the other methods stubbed. A merchant pilot needs the eight read methods, with writes that refuse, and its digests and metrics then operate with no write path.

**You lack a system entirely.** Examples are a referral surface without a cart or a business without order tracking. Turn off the relevant `enable_*` switch. Unlike a stub, the switch does alter the agent: the system's tools, its prompt lines and its grounding rule are removed on the Messages API, Agent SDK and Managed Agents paths alike. Park the flows that need the system under `skills/_staged/`. For the merchant agent, the config has switches for listing edits, inventory, pricing and campaigns.